Salesforce, Inc. is credited as the maker of a plugin in the Claude marketplace that is marked "Anthropic verified." The credit line on the listing reads "Made by Salesforce, Inc." Working through the hosted Tableau MCP server, the plugin covers exploring Tableau content and generating or modifying workbooks, and its name in the marketplace is Tableau.